A restaurant owner has sat through training sessions before and then done nothing with them, because he went home without a first step. If he spends an hour learning to have Claude run repeating work on a timetable, he wants something usable afterward.

"Scheduled tasks: hand Claude the work you repeat every week," the live webinar that Anthropic and its partner Andela scheduled for Dec 22, 2026, lists two things attendees take home. One is a set of ready-made prompts. The other is a one-week challenge to schedule their first task. A scheduled task is recurring work that Claude runs on a schedule while the user is away, and Anthropic says attendees leave knowing how to write their first one. The owner would therefore have prompts to start from and a week-long goal for setting up a task of his own.